**Test plan: a TypeScript wrapper that runs outcomes in sequence**

The wrapper drives Claude Managed Agents (beta) sessions through a queue of outcomes. An outcome is a rubric-graded task, and the grader reports each verdict in a `span.outcome_evaluation_end` event. Each test feeds recorded events to the wrapper and checks what it sends.

**Test 1: request shape.** Queue one outcome. Assert that the `sessions.create()` arguments contain no top-level `outcome`, `rubric` or `description`, because outcomes are not session-create fields. Assert that the task goes out as a `user.define_outcome` event.

**Test 2: revision keeps the loop alive.** Feed an evaluation-end event with `result: "needs_revision"`. The drain loop must keep reading, since the session is still running. A loop that exits on any `span.outcome_evaluation_end` fails here.

**Test 3: the exit condition.** The loop should break on the same idle gate used for sessions without outcomes:

```ts
event.type === 'session.status_idle' && event.stop_reason?.type !== 'requires_action'
```

Feed an idle event whose stop reason is `requires_action`, meaning the session is waiting on the client, and assert that the loop does not break.

**Test 4: no overlap.** Queue two outcomes. A session runs one outcome at a time, so the second `user.define_outcome` must not be sent until the first has produced a terminal evaluation-end event: `satisfied`, `max_iterations_reached`, `failed` or `interrupted`.

**Test 5: budget pause.** Feed an idle event with stop reason `budget_reached`. It passes the gate, yet the outcome is not finished. A session paused at its budget accepts only settle events, so assert that the wrapper sends neither the next `user.define_outcome` nor a steering `user.message`; the API answers both with a 400. Also assert that it does not record a cancellation after sending `user.interrupt`, which is accepted but ignored in this state and leaves the outcome active.